A developer building a warehouse routing tool gave her agent a stronger model to ask for planning advice. Now she wants the helper agents that plan individual delivery zones to ask it too, and she notices that it never turns up when the main agent lists its helpers.

In Claude Managed Agents (beta), this is by design. The advisor, a model that an agent consults mid-turn for strategic guidance, is not a subagent. A subagent is an agent that receives delegated tasks and reports back. The `list_agents` tool doesn't show the advisor, and `send_to_agent`, the tool for sending a subagent a follow-up message, can't reach it.

Access to the advisor belongs to the session's primary thread alone. Her zone-planning subagents can't consult it, so she should write any instruction about seeking advice into the main agent's system prompt and leave it out of theirs.